**New to this, and my claude.ai login belongs to two organizations. Where does Claude Code tell me which one it's using?**

The `/status` command shows it. Enter it at the Claude Code prompt:

```text
/status
```

Then read the row labeled `Organization`, which names the claude.ai organization that Claude Code is signed in to.

This value matters most for the Chrome integration, where Claude Code drives your browser through the Claude in Chrome extension. For people in several organizations, the extension has to be signed in to that same one. Otherwise the browser tools report "Browser extension is not connected", even though both use the same claude.ai account.